Three reviewer agents score short films for a festival's submission tool, and their written verdicts are suspiciously alike. The developer, using dynamic workflows in Claude Managed Agents (beta), assumed that separate reviewers could not see one another's notes.

Each agent in a session does run in its own thread, an event stream with its own conversation history. Storage is not separate, however: the threads of a workflow run share the session's container and files. Notes that one reviewer saves can be read by another.

Independent judgment therefore depends on the prompts. The developer should read the workflow the agent wrote, which means asking the agent to print it in a paid turn because the API doesn't return it, and check whether the reviewers' prompts keep them from each other's files. Prompts without that restriction are the flaw to fix.